**Decision guide: which block connects a Bedrock agent to what**

A Managed Agents agent on Amazon Bedrock, written as an `anthropic_beta_bedrock_agent` resource in the Anthropic Terraform provider, reaches gateways, other agents and skill folders through three different blocks.

**The agent needs an MCP server.** Add an entry to `mcp_servers` with the required `aws_agentcore_gateway` attribute. Its two fields are optional. `gateway_arn` is the gateway's ARN, and no two servers of one agent name the same gateway. `name` is a unique label of 1-255 characters that `mcp_toolset` configurations use to reference the server.

**The agent needs to delegate work.** Set `multiagent` with its required `coordinator` attribute. The optional `agents` list takes 1–20 entries, each an agent that the coordinator may spawn as a session thread. The accepted forms are an agent ID string, a versioned `{"type":"agent","id","version"}` reference, and `{"type":"self"}`. In the Terraform schema, choose the `agent` attribute, which has optional `id` and `version`, to name another agent. Choose the empty `self` attribute for recursive self-invocation:

```terraform
multiagent = { coordinator = { agents = [{ self = {} }] } }
```

A `self` entry has one blind spot: when it is swapped for another agent outside Terraform, the change does not appear in the plan.

**The agent needs a folder of skills.** Add an entry to `skills`, using either `sandbox_path` or `s3_mount`. For a folder in S3, `s3_mount` offers the optional fields `mount_path`, `s3_uri` and `region`, the last being the bucket's AWS Region, such as `us-east-1`.

**Each session needs its own S3 folder.** Use the template variable `{session_id}` as a folder name in `s3_uri`, typed literally. When a session is created, the service replaces the variable with that session's ID.